Someone trying to identify an organization's usage tier on Claude Models on Google Cloud (Anthropic managed) shouldn't rely on the label in the header of the Claude Console's **Rate limits** page. That label is identical across the whole offering and doesn't vary with the tier. An organization on the Start tier, for instance, finds the words **Custom tier** there, just as all the others do.